When a clinically significant finding, such as a change from baseline, appears after enrollment, the investigator or a qualified designee decides whether the participant's management must change, and each new clinically relevant finding gets reported as an adverse event. A participant taken off the intervention is still in the study, so the remaining procedures should be finished per protocol. This is the customizable sample wording offered for Section 7.1 Discontinuation of Study Intervention in the NIH/FDA template stored in Anthropic's anthropics/healthcare repository for the clinical-trial-protocol skill.